The `Authorization` header carries the credential in Anthropic's example request for the Claude API's Get Workspace Member endpoint. Its value is the word `Bearer` followed by the API key, which the example reads from the shell variable `ANTHROPIC_API_KEY`. In curl the header is wrapped in double quotes:

```bash
curl https://api.anthropic.com/v1/organizations/workspaces/$WORKSPACE_ID/members/$USER_ID \
    -H 'anthropic-version: 2026-10-21' \
    -H "Authorization: Bearer $ANTHROPIC_API_KEY"
```